**An upside-down page in a decorative typeface**

An event program might have one page upside down, headings in an ornate font and blurry small print. Each of those traits departs from what is recommended for a PDF sent to Claude. Turn the page upright, switch to standard fonts, and supply a version whose text reads clearly. These document-quality steps belong to the performance best practices for the Claude API's PDF support.